# Glossary: the API key exception in the Claude Admin API

These terms apply to Claude Console organizations.

**Sensitive action.** An Admin API request that can change who has access, weaken the organization's protections, or move its data. `POST /v1/organizations/invites` is one example. The intended credential is an access token with the `org:admin` scope, which is short-lived and so limits the harm of a leak.

**Default rule for API keys.** No API key of any type may perform a sensitive action until an admin decides otherwise. A script that sends a key gets a 403 with `api_key_sensitive_actions_disabled` in `error.details.error_code`.

**Allow API keys to perform sensitive actions.** The setting that lifts the default rule, also called the exception for API keys. While it is on, whoever finds a leaked key can perform sensitive actions too. It lives on the Security page at https://platform.claude.com/settings/security. Its state shouldn't be assumed: Anthropic switched it on in some organizations so that existing scripts kept working. Look at the page, and turn the setting off when nothing depends on it.

**Personal key and service account key.** API keys that are linked to an account, either a user or a service account.

**Console Admin API key.** An API key that belongs to neither a user nor a service account. Because of that, the exception leaves some sensitive actions closed to it, such as adding an OpenTelemetry destination.

**`api_key_sensitive_actions_enabled`.** The name of the update that the Compliance API's Activity Feed records when someone turns the setting on or off. It appears in `claude_organization_settings_updated`.